**Q: Memory store made with `anthropic_beta_memory_store`, attached to a session. Where does it mount?**

Under `/mnt/memory/`, in a directory based on the store's `name`. A memory store is a named container for agent memories that the Anthropic Terraform provider manages with this resource, and two rules turn its name into a directory name. First, the name is lowercased. Second, every run of characters other than ASCII letters and digits becomes one hyphen. Under those rules, `Team Runbooks & Notes` becomes `team-runbooks-notes`, because the space, ampersand and space form a single run and collapse to one hyphen.

For the exact path, read `mount_path` on the session's memory store resource.